**Where filtering, loops and verification passes live in a multi-agent run**

Suppose a task fans out to many agents, drops some of their results, loops over the rest and sends them through a verification pass. In Claude Code, all of that connecting logic can be written as plain code, with each agent's output stored in a variable. The same code launches the agents, known as subagents, side by side or stage after stage. That code is the JavaScript script of a dynamic workflow, a feature supported from Claude Code CLI v2.1.154 onward.